**Can someone show a full Claude Code settings file for one package that my whole API team can share?**

Commit this as `packages/api/.claude/settings.json`:

```json
{
  "worktree": {
    "sparsePaths": [
      ".claude",
      "packages/api",
      "packages/shared"
    ],
    "symlinkDirectories": [
      "node_modules"
    ]
  },
  "permissions": {
    "additionalDirectories": [
      "../shared"
    ],
    "deny": [
      "Read(./**/dist/**/*)",
      "Read(./**/build/**/*)"
    ]
  }
}
```

Every developer working in `packages/api/` then gets identical sparse paths, sibling access, and exclusions. `sparsePaths` limits which directories are checked out when Claude creates a worktree, `additionalDirectories` lets Claude read and edit `packages/shared/`, and the deny rules block reads of build output under `dist/` and `build/`.

One caveat: this file does not load inside a worktree created from the session, so repeat the deny rules in the repository root's `.claude/settings.json`.